Update Slack Workspace is a beta endpoint of the Claude API, called as `POST /v1/organizations/claude_tag/slack_workspaces/{id}`. It changes the Claude Tag settings that one Slack workspace stores. The `{id}` segment is the workspace's identifier, which starts with `slws_`, and the new values travel in a `settings` parameter in the request body. A successful call returns a `BetaClaudeTagSlackWorkspace` object describing the workspace.